A `pattern` in a Claude structured outputs schema holds a regex that can match fully (`^...$`) or partially. Supported features are groups `(...)`, the character classes `[]`, `.`, `\d`, `\w`, and `\s`, and the quantifiers `*`, `+`, `?`, and simple `{n,m}`:

```json
{ "type": "string", "pattern": "^(\\w+)-\\d{2,4}$" }
```

Unsupported features are backreferences (`\1`), lookahead and lookbehind (`(?=...)`, `(?!...)`), word boundaries (`\b`, `\B`), and complex `{n,m}` quantifiers with large ranges. Complex patterns might result in 400 errors. Some rules differ on Claude 5.5 and earlier models.